Twelve access-denied entries showed up in AWS CloudTrail on the morning a developer connected her library's catalog chatbot to the library's own encryption key. She had run the key check in the Claude Console three times and assumed each attempt had gone wrong somewhere.

The count matches normal behavior for customer-managed encryption keys (CMEK), the Claude feature that puts a key you hold in AWS KMS to use for Claude data. Every time Claude checks the key, four access-denied errors are added to CloudTrail, so three checks produce twelve. They are expected, they don't mean the key policy is broken, and they can be filtered out.

To judge whether setup worked on Claude Platform, she reads the result in the **Encryption keys** list after clicking **Verify**: **Connected** means the check passed, and **Connection failed** means it didn't.